Three skills make up what is included in the Claude marketplace plugin for searching the OpenAlex scholarly index. One of them tests a bibliography and is called check-references. Another looks for papers on a subject under the name literature-search. The last, research-landscape, shows who works on a field. Together they form the OpenAlex plugin.